An organization can make a managed machine accept settings only from Enterprise Admin Console organizations that it names. Claude Code then refuses developers who sign in to an Enterprise Admin Console organization outside that list, while logins through claude.ai or Claude Console aren't restricted by it. The organizations are identified by UUID, either one as a string or several as an array, such as `{"allowedAdminConsoleOrgUUIDs": ["xxxxxxxx-xxxx-xxxx-xxxx-xxxxxxxxxxxx"]}`. This managed-scope key, `allowedAdminConsoleOrgUUIDs`, has no value by default and arrived as an option for Claude Code v2.1.336 and later.